**The review item shows `user_actor`, so that person was logged in and typed the message, correct? And why is the email null?**

A signed-in sender is only one of three possibilities. In review items from the Claude API's beta Compliance API (`GET /v1/compliance/review/items/{item_id}`), a `user_actor` can be the signed-in user who sent the message, the user that the sending API key is linked to, or the creator of a key in a Claude Code Workspace.

As for the email, `email_address` is filled in only for someone who is currently a member of an organization that your API key can read. For anyone else it is null, and you still get `user_id` (`user_...`).